An IT consultant serves five clients who all want discounted access to Claude: a middle school, a state university, a city parks department, a 501(c)(3) animal shelter, and a candidate's election campaign. She needs to know which of them should apply.

The discount comes through Claude for nonprofits, offered on the Team and Enterprise plans. Eligible groups are 501(c)(3) organizations and their international equivalents, K–12 schools, and qualifying healthcare organizations. Excluded groups are government agencies, political campaigns, higher education institutions, and healthcare systems.

On her list, the shelter and the middle school qualify. The university is higher education, the parks department is a government agency, and the campaign is political, so those three do not. Healthcare clients would need a closer look, because a qualifying healthcare organization is eligible while a healthcare system is not.